**On Foundry, speed is chosen by model ID**

With Microsoft Foundry (`foundry`) as the inference provider, an agent in self-hosted Claude Managed Agents gets fast mode by naming a dedicated model, and its `speed` field (`Speed` in C# and Go) stays unset. All requests to that model run in fast mode at a price above the standard one. For Claude Opus 5.5 the model is `claude-opus-5-5-fast`. It has to be deployed in Foundry with that same name and listed in the settings file, with the change applied, before you assign it to agents:

```yaml
models:
  settings:
    claude-opus-5-5-fast: {}
```